A pass rate should reflect only trials where the model produced a scorable answer. That requires a status or error field in the result schema, kept apart from `passed=False`, which lets infrastructure failures be filtered, counted and retried on their own. A crashed sandbox, a tool exception, a timeout, an out-of-memory kill, an API or rate-limit error, an output parsing error, a response cut by the output-token cap or a grader that never ran contaminates the headline figure when quietly scored as 0 or "pass". Anthropic's eval-audit-and-sweep skill gives this warning in its audit checklist item "Infra failures distinguished from model failures".